**Q: Array settings in Claude Code merge across files, so with `["claude-sonnet-5"]` as `fallbackModel` in my project and `["claude-haiku-4-5"]` in my user settings, I get both as backups. Correct?**

Not for this key. Most array settings do merge, but `fallbackModel`, the ordered list of backups used when your primary model is overloaded or unavailable, is an exception. The highest-precedence file that defines it supplies the whole chain, so your setup yields `["claude-sonnet-5"]` only. To have both, list both in the project file:

```json
{
  "fallbackModel": ["claude-sonnet-5", "claude-haiku-4-5"]
}
```

Length is capped too: Claude Code keeps at most three distinct allowed models from the list and ignores the rest.